`agent.created`, `agent.updated`, `agent.archived` and `agent.deleted` are the four Claude Managed Agents webhook types for agent resources. Three of them mean what their names say: the agent was created, archived, or permanently deleted. `agent.updated` is narrower. It fires when a new agent version is published, and updates that do not create a new version do not fire it. Each name is delivered in the payload's `data.type` field.